Commercial SPIFFE issuers, and any other issuer besides SPIRE, use the same Anthropic-side steps as SPIRE for Workload Identity Federation with the Claude API: configuring Anthropic, acquiring and using the token, and scoping the federation rule. This holds because `sub` and `aud` are the same across implementations, provided the issuer also populates `iss` and `iat`. The OIDC discovery endpoint and the retrieval of JWT-SVIDs (signed workload tokens) are configured from the vendor's own documentation.